**Once Claude Desktop is on my Debian box, I assume I'll have to download a fresh installer for each new version. Is that how it works?**

No. With the Claude Desktop beta for Linux, announced by Anthropic on June 30, 2026, updates come with your regular system package updates. That holds after you have set it up the documented way, which is to add Anthropic's apt repository and then run:

```
sudo apt install claude-desktop
```

From that point, new versions of Claude Desktop arrive alongside your other package updates when you update the system. This applies on Ubuntu as well as Debian, the two distributions that the beta supports.